**Say Claude has already read a few files before it notices that the Drive belongs to another company. What does the Small Business plugin tell it to do with them?**

The content gets thrown out. The fourth tenant-scope rule in Anthropic's Small Business plugin says that anything from a mismatched document store, meaning one that turns out not to be the owner's, is discarded, not summarised. If a read happened before the mismatch was noticed, Claude is told to do three things: say that the read took place, drop the material from the working set, and carry none of it into a deliverable.